**Legal says we confirmed the "program requirements" when accepting the terms. What response times did that commit us to?**

Two deadlines apply to a company that confirmed the program requirements when it accepted the terms for Enterprise Frontier Safeguards, which is in beta. You respond to Anthropic's alerts within 48 hours, and you report back within 7 days. Check one more thing with your legal team: whether the company applied in the Verification Portal. If it did, its security contact also has to be reachable 24/7 for these alerts. Companies that didn't confirm the program requirements aren't asked for 24/7 coverage.